**Why a chain of forked conversations isn't possible in Claude Code**

Suppose you want to try several approaches in parallel from one starting point in Claude Code, and then have each of those branches split again in the same way. The first step works, but the second does not. Each branch is a fork, meaning a subagent that starts with the entire conversation instead of a fresh context, and forks are unable to start forks of their own.